Listing a Claude Managed Agents session's files from the command line takes two options on the `ant` CLI's file listing command. One, `--scope-id`, identifies the session. The other names the beta, because session-scoped listing requires the Managed Agents beta header even though the Files API otherwise needs none. That second option is `--beta`, shown here with `SESSION_ID` holding the session's ID:

```bash
ant beta:files list --beta managed-agents-2026-04-01 --scope-id "$SESSION_ID"
```